**Q: Tokens, cost, run time for one Managed Agents session: which fields?**

Fetch the session with the Claude API's beta Get Session endpoint (`GET /v1/sessions/{session_id}`) and read two objects.

The `usage` object covers consumption. Token counts are in `input_tokens`, `output_tokens`, `cache_read_input_tokens` and `cache_creation`, which splits into `ephemeral_1h_input_tokens` and `ephemeral_5m_input_tokens`. It also reports `active_seconds`, `list_cost` and `server_tool_use`, the last with `web_fetch_requests` and `web_search_requests`. Inside `list_cost`, `amount` is a string rather than a number, paired with a `currency`:

```json
"list_cost": {
  "amount": "2500",
  "currency": "USD"
}
```

The `stats` object is separate and gives `active_seconds` and `duration_seconds`. In the example response, `duration_seconds` appears only under `stats`.